**Q: How does Anthropic's `pptx` skill put icons on slides?**

The `pptx` skill in anthropics/skills turns `react-icons` components into PNG images in three steps. First it renders the icon to SVG with `ReactDOMServer.renderToStaticMarkup`. Next it rasterizes the SVG with `sharp` at 256px or more. Finally it inserts the resulting buffer, called `buf` here, through `pptxgenjs`:

```js
addImage({ data: "image/png;base64," + buf.toString("base64") })
```

The `image/png;base64,` prefix on the data string is required. According to the skill, `react-icons`, `react`, `react-dom` and `sharp` are preinstalled, so `npm install react-icons react react-dom sharp` is needed only if a `require` fails.